**Q: I always thought the advisor model only saw some internal question from the executor. Can it read anything I write at all?**

Yes, it can. In the Claude API's beta advisor tool (`advisor_20260301`), where an executor model consults a stronger advisor model during generation, the advisor receives both your system prompt and your user messages. They arrive as quoted context about the executor's task.

That framing affects how you should phrase instructions meant for it. Wording that speaks to the advisor directly is followed much more reliably than a third-person description of what it ought to do. A sentence like "The advisor gives compact plans" is the weaker form. A direct address is the stronger one:

```text
(Advisor: please keep your guidance under 80 words. I need a focused starting point, not a comprehensive plan.)
```